**Pre-warm fails when I copy my output format and tool choice. Expected?**

*My production Claude API requests set `output_config.format`, and some force a tool call. I cloned one, changed `max_tokens` to 0 to warm the prompt cache, and it was refused.*

Yes, that is expected. With `max_tokens: 0`, each of the following produces an `invalid_request_error` on its own: `output_config.format`, `tool_choice` set to `{"type":"tool"}`, and `tool_choice` set to `{"type":"any"}`. Remove them from the pre-warm request.

The restriction names the `format` field, so don't discard all of `output_config`. Effort lives there too, as in `output_config={"effort": "high"}` in the Python SDK, and for adaptive-thinking traffic the pre-warm should send the same effort value as your real requests.